Letting a Claude API stream sit idle for 15 minutes on Node.js takes two changes in the Anthropic TypeScript SDK. The SDK's idle limit, `streamIdleTimeout`, is one of them, but Node's `fetch` enforces a 5-minute limit of its own that must be lifted too. The second change is an undici (version 7) `Agent` with a matching `bodyTimeout`, passed to the client as the `dispatcher` inside `fetchOptions`.

```typescript
import Anthropic from "@anthropic-ai/sdk";
import { Agent } from "undici";

const client = new Anthropic({
  streamIdleTimeout: 15 * 60 * 1000,
  fetchOptions: { dispatcher: new Agent({ bodyTimeout: 15 * 60 * 1000 }) }
});
```